**Two symptoms of a thread helper left on its defaults**

A chat service built on Anthropic's SDK message thread helper can show two symptoms. Its error handler may receive `thread_unsupported_request` from the Claude API. Or one conversation uploads its complete history turn after turn, although message threads (beta) exist to send only new messages; the API can't store that conversation, and the helper replays it each time. By default `thread_fingerprint_mismatch`, raised when a fixed field changes within a thread, reaches application code too. The first two behaviors come from creating the helper without `continue_unthreaded`, which would switch those conversations to requests without `thread`.